Tomasz runs a nightly job that reports on a codebase. He needs three things fixed in advance: which model answers, how long the back-and-forth can go on, and which folder the agent works in.

The Claude Agent SDK has an option for each, set on the options object passed to `query()`. `model` picks the model. `maxTurns` in TypeScript, spelled `max_turns` in Python, puts a ceiling on the number of turns. `cwd` sets the working directory.

```typescript
const options = {
  model: "claude-sonnet-5",
  maxTurns: 8,
  cwd: "/path/to/repo",
};
```

The Python form is `ClaudeAgentOptions(model="claude-sonnet-5", max_turns=8, cwd="/path/to/repo")`. Only the turn cap changes its spelling between the two languages, and Tomasz can leave out any of the three because every field is optional.